The Files API on Claude Platform is not eligible for zero data retention (ZDR). The feature uploads files to Anthropic's secure storage so that later requests can point to them by `file_id`. Those files persist after the upload request finishes, staying until someone explicitly deletes them or until their configured expiration arrives. The ZDR status of the Files API is therefore given as Not eligible.